In the Anthropic Terraform provider's `anthropic_beta_agent` resource, which describes a Claude Managed Agents agent, `multiagent.multiagent_20261001.subagents.enabled.predefined_agents` is an optional list attribute. It names the predefined agents that this agent can spawn as session threads, and it holds at most 20 entries. Its default is null. Null and an empty list mean the same thing: the agent has no predefined agents. In the example, `researcher` is another `anthropic_beta_agent` resource in the same configuration.

```terraform
multiagent = {
  multiagent_20261001 = {
    subagents = {
      enabled = {
        predefined_agents = [{ agent = { id = anthropic_beta_agent.researcher.id } }]
      }
    }
  }
}
```